Automatic document pulls replace manual pasting once Box is connected, although the connection is optional. Claude Code users set it up through `/mcp` or by adding the Box MCP to their config. Claude Cowork users open Settings, then Connectors, then Add, choose Box and sign in. These steps are the example phrasing that the cold-start-interview skill of the law-student plugin, from Anthropic's claude-for-legal repository, gives Claude for telling a user that Box isn't connected.